A meeting that is logged twice in a CRM is a visible error, and it clutters the record that a business owner depends on. To avoid this, each scheduled sweep has to know where the last one ended. The crm-autopilot skill in Anthropic's small-business plugin therefore instructs Claude to save the run timestamp whenever it performs the sweep, which the skill calls standing mode.